**What kinds of in-meeting Zoom Apps are there?**

The In-Meeting Apps guide in the Zoom plugin (part of Anthropic's knowledge-work-plugins repository) distinguishes five types of Zoom App:

- A sidebar app is a panel alongside the meeting.
- An immersive app uses the full-screen Layers API.
- Camera mode is a virtual camera overlay.
- Collaborate is an app with shared state.
- A background app runs without visible UI.

For each of the five types, the guide also names the key APIs that go with it, so the choice of type tells you which calls you will be working with.